**Fitting two clusters under the three-client cap of an MCP tunnel**

Two Helm clusters left at their default of 2 pods each would run four tunnel clients, which is one more than a Claude Enterprise MCP tunnel allows across all its clusters and hosts. A split of 2 and 1 fits. If the existing cluster is the one whose number drops, that change has to be applied there too. The Helm value that carries this number for each cluster is `gateway.replicaCount`.